The sprint board of a pet-adoption matching site holds three cards: read a header from each Claude API reply, pass a reply's HTTP body onward piece by piece, and show Claude's answer as it is generated. The team assumed that one feature of the Anthropic Python SDK would close all three. Each card needs something different.

For the header card, call the method through `.with_raw_response`, as in `client.messages.with_raw_response.create(...)`. This property exposes the raw HTTP response, which is useful for headers and other metadata.

For the body card, use `.with_streaming_response` as a context manager. It lets the application stream the response body itself.

The third card belongs to neither property. Streaming Claude's output as events is a separate SDK feature, covered under Streaming responses, and `.with_streaming_response` is a tool for handling the HTTP body.